**Q: We already keep a spreadsheet mapping every policy to its owner. I assume the regulatory-legal cold-start interview can use that instead of quizzing me?**

Yes. In the policy-library step of `/regulatory-legal:cold-start-interview` (regulatory-legal plugin, Anthropic's claude-for-legal repository), Claude is told to ask first whether you have an existing index: a spreadsheet, a table of contents or a wiki page that maps each policy to its owner. You can paste the contents or share a file path, and Claude imports it so you don't rebuild it from memory.

Without an index, Claude asks one question at a time: where the policies live (Drive, SharePoint, Confluence, Notion), whether there is a naming convention or index or just files, and who owns each policy. The ownership answers let gaps be routed to the right person.